**Q: New here. I told Claude Sonnet 5.5 to reply in JSON, and it wrote out its math first, then the JSON. Is the answer broken?**

Probably not. When JSON is requested only in the prompt, without structured outputs, Claude Sonnet 5.5 often works the problem out in the response text and writes the JSON at the end. That JSON usually holds the right answer. What fails is a parser that expects the entire response to be JSON.

Two fixes help. First, extract the last JSON value in the response instead of parsing the whole text. Second, consider `xhigh` effort with adaptive thinking. The model then does its working in its thinking and nearly always returns JSON alone, with total output tokens about the same as at `high`.